# Review comments on a connector-counting script

The pull request below counts connector (MCP server) calls in local session transcripts fetched from the Compliance API, which exposes these sessions to Claude Enterprise organizations. It is plain Python over the response's `data` array, fetched with default parameters.

```python
def count_connector_calls(data):
    n = 0
    for msg in data:
        for block in msg["content"]:
            if block["type"] == "tool_use":
                args = json.loads(block["input"])
                if block["name"].startswith("mcp__"):
                    n += 1
    return n
```

**Comment 1: correct for two products only.** Cowork and Claude Code invoke each connector tool as `mcp__<server>__<tool>`, and that string is the block's `name`, so the prefix test works there. Claude Science reaches connectors from code run by its `repl` tool. Its transcripts have no block named after a connector, so this function always returns zero for them. Parse the `repl` block's `input` and search the code for calls like `host.mcp("<server>", "<tool>", ...)`. Don't rely on results either: connector output is in the `tool_result` only if the code printed it.

**Comment 2: `json.loads` can fail.** When a byte cap cuts a string, the API breaks it on a character boundary, appends an in-band suffix and sets `"truncated": true`. The remainder is invalid JSON. Check the flag first, and refetch with a higher cap when needed.

**Comment 3: raise the cap at fetch time.** `tool_use_input_max_bytes` and `tool_result_max_bytes` both default to 10,000 bytes, which can hide a connector call deep in long code. Send `tool_use_input_max_bytes=-1` for the server maximum, about 1 MiB per string. Do not send `0` to mean unlimited; it returns 400. Oversized values are clamped, and `text` blocks keep a fixed cap of about 1 MiB regardless.

```python
if block["name"].startswith("mcp__"):
    n += 1
elif block["name"] == "repl" and not block["truncated"]:
    n += str(json.loads(block["input"])).count("host.mcp(")
```